Jonas, a backend developer, works in a very large repository and has several remote tool servers configured that he rarely signs in to. Starting Claude Code in a fresh working copy is slow, and he wonders whether those unused servers get a sign-in registration from him at all.

Two improvements in Claude Code 2.1.265 apply. For remote MCP servers that need sign-in, Claude Code no longer registers an OAuth client with them until the user actually authenticates. The servers Jonas never signs in to get no client registration.

For the working copy, the release improved `--worktree` startup on large repositories by checking out the new worktree in parallel:

```bash
claude --worktree
```

The parallel checkout requires git 2.32+, so Jonas confirms that his installed git is at least that version.